**Briefing: limits the QuickDesign skill places on adding brands**

The QuickDesign CLI lets an agent add a brand to Spy Brands, its competitor ad library, with `quickdesign spy add`. The QuickDesign skill restricts how Claude may use that command.

*No silent adds.* Claude must confirm through `AskUserQuestion` every time. The reason is not price, since the add burns no user-visible credits. The command hits Meta Ad Library, and it writes a row to a public database that shows up in other users' `spy brands` lists. Claude also sets expectations beforehand by listing the step, the 0-credit cost and the ~10s latency in its plan summary.

*One question for several brands.* A request such as "compare X, Y, Z's ads" may involve more than one missing brand. Claude gathers all the misses into a single multi-select `AskUserQuestion` instead of sending a prompt per brand, and it does not add multiple brands in one turn without asking.

*A stopping point for page lookup.* Resolving a brand's Facebook page can fail. When the resolution strategies are used up, Claude accepts that the add won't happen this turn, says so, and suggests that the user grab the Facebook URL manually.

*No direct database edits.* Until `spy remove` ships, a wrongly added brand has to be deleted by hand. Claude takes the brand UUID from the earlier `spy add` output and sends the user this SQL:

```sql
DELETE FROM spy_brand_ads WHERE brand_id = '<uuid>'; DELETE FROM spy_brands WHERE id = '<uuid>';
```

The user runs it in Supabase Studio's SQL Editor. Claude does not run it, because the project's CLAUDE.md forbids agents from touching the live database.